`mcp_oauth` is the `auth.type` of a Claude Managed Agents (beta) vault credential that holds OAuth tokens for an MCP server. Beside `auth` sits a `display_name`. Inside `auth` go the server URL, the current access token, its expiry time and a nested `refresh` object, as in this JSON for Notion:

```json
{
  "display_name": "Notion (workspace-foo)",
  "auth": {
    "type": "mcp_oauth",
    "mcp_server_url": "https://mcp.notion.com/mcp",
    "access_token": "<current access token>",
    "expires_at": "2026-04-02T14:00:00Z",
    "refresh": {
      "refresh_token": "<refresh token>",
      "client_id": "<your OAuth client_id>",
      "token_endpoint": "https://api.notion.com/v1/oauth/token",
      "token_endpoint_auth": { "type": "none" }
    }
  }
}
```